**apt, dnf and apk for Claude Code**

apt, dnf and apk are Linux package managers that can install Claude Code. This route is available on Debian, Fedora, RHEL and Alpine. It is offered in addition to the other Claude Code installation methods, which are the recommended native install, Homebrew and WinGet. After installing by any of these methods, running `claude` in a project's terminal starts a session.